The agentic loop in Claude's Message Batches API is the same server-side loop that the synchronous Messages API runs when a request uses server tools such as web fetch or code execution. The batch version differs in how long a turn can go on. A batch worker has no open connection to maintain, so it can run more iterations in a turn than a synchronous request before it returns `stop_reason: "pause_turn"`, the value that marks an incomplete turn.